Deliverables, proof, talking points, filming instructions, review and usage rights make up the creator production brief that one skill prepares for user-generated content (UGC) video ads. Contacting creators and booking them are left outside that skill's work. In the Claude marketplace plugin UGC Video Ads Skills - Automations.app, it is listed under the name `ugc-creator-brief`.